**Worked example: mapping a team's tools to Anthropic's sales plugin**

Suppose a sales team keeps its deals in Salesforce, stores documents in SharePoint and Notion, and records calls with Gong and Fathom. The team wants to know how these tools line up with the sales plugin in Anthropic's knowledge-work-plugins repository, which groups connectors by category.

*CRM.* Salesforce is one of four included CRM servers, alongside HubSpot, Close and Monday. Had the team used Pipedrive, Attio, Zoho CRM or Copper, it would have found its product among the other options rather than the included servers.

*Docs and knowledge base.* Both document tools are included. The category covers Google Drive, Notion, Atlassian (Confluence) and Microsoft 365 (SharePoint), and it names Box, Dropbox and Guru as other options.

*Conversation intelligence.* Here the team's two tools fall on different sides. Gong is included, as are Fireflies, Zoom and Otter.ai. Fathom is listed as another option, together with Granola and Chorus.

*What needs an admin.* Two of the team's tools depend on setup at the organization level. Salesforce and Microsoft 365, the connector that supplies SharePoint, must each be enabled in Claude by an admin before anyone can sign in. The Salesforce step includes setting up the organization's own Salesforce app.

The result is four included tools (Salesforce, SharePoint, Notion and Gong), two of which wait on the admin, and one tool, Fathom, from the other options. Once Salesforce and Microsoft 365 are connected, the plugin's skills use them the same way as any other CRM or knowledge base.